A catering-menu planning company is negotiating with a large venue group that wants a promise: the way it connects its own Claude account to pay for usage won't change for a year. The lead developer is asked whether she can sign off.

The connection uses Linked billing, which belongs to Claude Platform OAuth. Claude Platform OAuth is a Beta Service, meaning prerelease software. Its endpoints, parameters and behavior can change during the beta, and it might not be suitable for production use, so she has no basis for guaranteeing a fixed integration.

The service is provided under the developer's agreement with Anthropic, such as the Commercial Terms of Service (https://www.anthropic.com/legal/commercial-terms), and under the Service Specific Terms (https://www.anthropic.com/legal/service-specific-terms). She should review both before committing to anything with the venue group.